An unrecorded certificate authority (CA), old or new, accounts for one certificate in a Claude Enterprise MCP tunnel check only under three joint conditions. First, an extra-CA case applies: a failed or unfinished replacement, a lost CA, a previously connected install printing nothing or a fingerprint missing from **Certificates**, or a return to the old CA. Second, a running proxy might still serve it. Third, you have no record of its fingerprint. When all three hold, the Owner revokes no certificate on the tunnel, contacts your Anthropic account team, and still checks the tokens.